As a workflow run advances in the Claude Managed Agents beta, the session's stream shows it moving in and out of phases, given an agent with dynamic workflows turned on. Entry is announced by `workflow_run.phase_started` and exit by `workflow_run.phase_ended`. Each one includes `workflow_run_id` along with `workflow_run_phase_id` (Java: `workflowRunPhaseId`; PHP: `workflowRunPhaseID`; C#, Go: `WorkflowRunPhaseID`). The exit event has an extra field, `phase_started_id`.